To keep things simple, Fatima puts both the proxy and the machines that run Claude's coding sessions in one Kubernetes cluster, in separate namespaces. She realizes that a pod created on the session side might ask to be scheduled right beside the proxy.

This layout needs one more control. When the self-hosted Agent Proxy (public beta) runs in a pod and the Claude Code runners share its cluster, an admission policy should refuse pods in the runners' namespace that target the proxy's nodes. It supports a condition for using a pod at all: apart from the cluster's own controllers and administrators, no other workload can run on the proxy's node.

The policy comes on top of the two conditions that must hold before any key goes into a Secret: nothing else reads the proxy's secrets, and nothing else changes the proxy.